Tasting notes for a craft brewery's seasonal beers are drafted by a background job that calls the Claude API. The job signs in to Okta as a service application, and its developer wants Anthropic to accept this job specifically. She planned to invent a label for it, but the token already names the job.

When a service app obtains an access token through the OAuth 2.0 `client_credentials` grant, Okta fills the `sub` (subject) claim with the app's Client ID. In Workload Identity Federation, which exchanges such a token for a short-lived Anthropic access token, a federation rule can match on that claim. She copies the Client ID into `match.subject_prefix`:

```json
"match": {
  "subject_prefix": "0oa1b2c3d4e5f6g7h8i9",
  "audience": "https://api.anthropic.com"
}
```

The string `0oa1b2c3d4e5f6g7h8i9` is an example; her own app's Client ID replaces it.